**Prompt caching and example-heavy prompts**

Prompt caching is the reason that the Claude Cookbook recipe "Generate synthetic test data for your prompt template" (August 2024) gives for adding examples generously. It said that with the advent of prompt caching, there had never been a better time to add many examples to a prompt to improve Claude's performance. In the recipe's workflow, those are multishot examples: test inputs that Claude generates for a template's variables, each placed in the prompt with a golden answer, its ideal output.